"Providers" is a defined term in Anthropic's Consumer Terms of Service. In the update that took effect on April 15, 2024, Anthropic revised the definition to include four kinds of parties: its affiliates, its licensors, its distributors, and its service providers. This revision was one of the key changes that Anthropic summarized for that update.